The stdio wire format of the Model Context Protocol (MCP), specification version 2026-07-28, is one newline-delimited JSON-RPC message per line over a reliable bidirectional byte stream. It works unchanged over Unix domain sockets, TCP connections, or any similar channel. Custom MCP transports built on such streams SHOULD reuse this framing and the stdio message rules. Only the subprocess-specific aspects need channel-specific equivalents: launch, `stderr`, shutdown by closing the stream, and process restart.